An operations lead at an online retailer doesn't launch session machines by hand. A coordinating process starts them, so she puts the proxy token setting on that process, expecting it to be handed down. Instead the process refuses to start.

In Claude Code self-hosted environments (public beta, Team and Enterprise plans), that coordinating process is the `self-hosted-runner orchestrator` subcommand, which starts runners, the processes that run cloud sessions inside your network. The orchestrator doesn't accept `--proxy-authorization-command` or `--proxy-authorization-file`, the two flags that supply a `Proxy-Authorization` header value for an egress proxy. It rejects their environment variable forms too, so swapping the flag for a variable won't help.

She removes the setting from the orchestrator and passes the flag to each runner that the orchestrator starts. The flags require Claude Code v2.1.238 or later.